A senior programmer is tired of generated snippets that ignore the surrounding project, and he wants to know whether any company has reported code output that takes context into account. GitLab, a platform for software development, deployment and security, gave such a report about Anthropic's Claude 3 models, which it chose for its AI-powered Duo features. Taylor McCaslin, Group Manager of Product, Data Science AI/ML at GitLab, said in Anthropic's customer story: "We see consistently strong performance from Claude 3 models for thoughtful, holistic, and contextualized code generation and other software development-related tasks." McCaslin attributed this partly to Claude's long context window, meaning the amount of text that the model can take into account at once. The assessment is McCaslin's and concerns Claude 3 models.